**Whose access applies when Claude Code runs something locally**

Any file the developer can open and any service the developer can connect to is, by default, also within reach of the programs that Claude Code launches on that computer. That inherited access covers three groups. The first is shell commands run by Claude. The second is hooks and local MCP servers, whether the developer added them or a plugin supplied them. The third is programs that a Claude Code mod starts.